**Q: I compared old versions of Anthropic's Privacy Policy and saw Section 10 was reworded in December 2024, with other parts moved around. Does that mean Anthropic started processing data differently then?**

Those edits did not reflect new processing. In the update effective December 17, 2024, Anthropic clarified potentially ambiguous wording in Section 10 (Legal Bases for Processing). It called these non-substantive clarifications meant to better describe its practices at the time, and said they did not stem from any change to its data processing activities. The reorganization you noticed was done to make the content easier to read, again without changing the substance of any disclosure.